**Stable attribution for your customers**

Plan for each of your own customers to keep the same profile over time if you serve them with Enterprise Frontier Safeguards (EFS) on Claude. A necessary change is allowed, but two changes for the same end customer must not fall within any 30-day period. The item under this rule is the end customer's user profile, whose ID you send on each request, and its ceiling is one change per such period.